Structure & Identity, Access, Governance, Spend, and Visibility: these are the five areas in which a company makes choices when it rolls out Claude Enterprise. Together they determine how Claude works for the organization. A rollout lead who wants to study this set of five decisions will find it taught on Claude Academy, in the course named "Deploying Claude Enterprise with Confidence," whose subtitle is "The five decisions that shape your rollout."